Having done his early analysis in Seurat, a hematology researcher now wants to move his gene and antibody data into a Python model. His exported protein values have already been through a normalization step, and he wonders whether that is a problem.

It is. totalVI, the scvi-tools model for CITE-seq data (RNA plus surface proteins), needs raw counts. The totalVI reference in the scvi-tools skill of Anthropic's Bio-Research plugin says the protein data must be raw ADT (antibody-derived tag) counts, not CLR-normalized values. It warns that Seurat's `NormalizeData(normalization.method = "CLR")` transforms the counts, so when importing from Seurat he must use the original assay. On the RNA side, the reference saves the counts in their own layer, which later steps read from:

```python
adata.layers["counts"] = adata.X.copy()
```